**Every MCP integration I've built ends with a token in storage and a calendar reminder to rotate it. Does Claude Managed Agents have anything that avoids that?**

Yes: workload authorization grants (WAG), which are part of agent identity in Claude Managed Agents. With WAG, an agent calls an OAuth-protected MCP server under its own identity instead of appearing as you, the developer. You have no token or secret to create, store, or rotate. The mechanism is based on the IETF Workload Authorization Grant draft specification (draft-carleton-workload-authz-grant). Two limits apply. The feature is in beta on the Claude API and available only by request, and the MCP server has to support WAG, which you can confirm in that server's documentation.